The priority matrix in the synthesize-research skill, part of Anthropic's product-management plugin, sorts research findings along two axes, frequency and impact. High frequency with high impact marks top priority findings. Low frequency with high impact marks findings that are important for specific segments. High frequency with low impact points to quality-of-life improvements. Low frequency with low impact means the finding is noted but deprioritized.